For a year, a gardening-supply retailer's advice bot on Claude Opus 5.5 moved conversations freely: to a different model at busy times, and between two accounts. The developer assumes that earlier reasoning always travels with a chat, and is now designing the Claude Opus 5.6 version on that assumption.

That freedom belongs to the older model. Thinking blocks, the parts of a response that hold the model's reasoning, are more portable on Claude Opus 5.5. They carry over to several other models, and they aren't tied to an account. Claude Opus 5.6's blocks have neither property. The API drops them from requests to other models, and they work only in the account that produced them or a linked one (accounts are organizations on the Claude API). The new design should keep each conversation in its original account and send the full history.